**Our "Link to Anthropic" button is visible to all users. Problem?**

*Anyone on a customer's team can click it in our app and get a Verification Portal enrollment link. What happens to non-admins?*

They stop at **Admin access needed**. Linking a Claude Platform user profile is reserved for an admin or owner of the end customer's Anthropic organization, so that's who should get the link.

A person who sees that message has two ways forward. If they are an admin or owner in another organization, they can switch to it in the portal. If not, an admin or owner of their Anthropic organization has to open the link, so tell the customer that. The link lasts about an hour, which matters if it's passed along.